`issuer_url: url must use https scheme` is the message a developer sees while hooking a parking-garage help bot up to the Claude API. The address entered was `http://login.parkdemo.example:8080`.

Workload Identity Federation, which exchanges an identity provider's JWT for a short-lived Anthropic access token, validates every URL that Anthropic connects to: `issuer_url`, `jwks.discovery_base` and `jwks.url`. Each one needs:

- the `https` scheme,
- port `443`, written out or left as the default,
- a public DNS hostname that resolves to public IP addresses, never an IP literal.

A violation returns `400 invalid_request_error`, and the message starts with the offending field's name. Here, switching to `https` is only half the fix, because port `8080` also breaks the rules.

An `issuer_url` that Anthropic never fetches is exempt: in `inline` or `explicit_url` mode, or in `discovery` mode with `jwks.discovery_base` set.